RSVPify appears in the Claude marketplace at claude.com/marketplace/plugins/rsvpify. It is listed as a connector for running event operations in the RSVPify platform with Claude, from one end of the work to the other. The listing's tagline reads "Run your event operations in RSVPify, end-to-end", and an "Add to Claude" option on the same page opens in a new tab.